`clinical-trial-protocol@life-sciences` is the plugin that installs the Clinical Trial Protocol Draft Generation skill in Claude Code. It comes from the `anthropics/life-sciences` marketplace, so the marketplace is added first and the plugin is installed second:

```
/plugin marketplace add anthropics/life-sciences
/plugin install clinical-trial-protocol@life-sciences
```

The skill is a sample that generates initial phase 2 or phase 3 trial protocol drafts, and its README.md file should be reviewed before use.